Yuki manages the web presence of an architecture studio: a main site, a blog on one subdomain and a portfolio on another. The partners have decided that ClaudeBot, Anthropic's robot for collecting content that could contribute to model training, should stay away from all of it. Yuki edited one file on the main site and thought the job was finished.

Blocking an Anthropic bot from an entire website means adding a rule to the robots.txt file in the top-level directory:

```
User-agent: ClaudeBot
Disallow: /
```

The step Yuki missed is that this must be done for every subdomain to be opted out, so the blog and the portfolio each need the rule as well. The rule names one bot; Anthropic's other two robots, Claude-User and Claude-SearchBot, are controlled by rules carrying their own names.